Slimming down a response before handing it on can hurt the developer at the other end. A wrapper around the Claude API that returns only visible text, for example, leaves its caller unable to resend assistant turns exactly, which models with preserved thinking call for. Two items should survive on the way back through any library, proxy or gateway. The first is any thinking block with empty text, whose encrypted reasoning lives in `signature`; the second is the `input_transformations` array.